A technical writer at a clearing house is preparing a briefing on community groups around the Model Context Protocol (MCP). For the finance group he needs to state when it was chartered and whether its remit has changed since, and his notes from two colleagues disagree.

The charter history of the MCP Financial Services Interest Group (FSIG) has two entries. The initial charter was dated 2026-06-25. On 2026-11-20, a clarification was proposed that covered problem-first scope, existing-solution discovery and escalation led by Working Groups (WGs). That second entry was recorded as a proposal, subject to Core Maintainer approval. His briefing should therefore give 2026-06-25 as the date of the initial charter and describe the 2026-11-20 change as proposed and subject to approval, without calling it adopted.